A fitness app's engineer was about to paste a one-line command with a credential typed inline, then paused to look for a way to enter it without showing it on screen. The goal is to let the installer create certificates for the link between claude.ai and an internal workout database.

With the **Setup token** option of an MCP tunnel in Claude Enterprise, the Helm install uses an Owner's setup token to add its certificate authority through the tunnel certificate API (beta). The token belongs in a Secret named `tunnel-setup`, under the key `setup-token`. These bash or zsh commands remove any old copy and read the token silently:

```bash
kubectl -n mcp-tunnel delete secret tunnel-setup --ignore-not-found
(
  printf 'Setup token: '; read -rs TOKEN; echo
  [ -n "$TOKEN" ] && printf %s "$TOKEN" |
    kubectl -n mcp-tunnel create secret generic tunnel-setup \
      --from-file=setup-token=/dev/stdin
)
```

Success shows as `secret/tunnel-setup created`. An install with another name uses that name as the namespace.